The `reg-gap-analysis` skill in the AI Governance plugin of Anthropic's claude-for-legal repository ranks compliance gaps in Step 4 using four criteria. The first is a "hard deadline with teeth": an effective date combined with active enforcement and real penalties. The second is prohibited practice, and a gap that is a prohibition rather than a process requirement becomes first priority regardless of enforcement date. Third comes the effort-to-impact ratio, since updating policy language is cheap while adding human oversight to a deployed system is not. Fourth is use case overlap, which lifts gaps touching several registry use cases above those touching one.